**Design walkthrough: mapping five requirements to MCP features**

Consider a hypothetical Model Context Protocol (MCP) server for a database-backed application. Each requirement below is matched to a feature using the guidance in `resources-and-prompts.md`, a reference of the `build-mcp-server` skill in the `mcp-server-dev` plugin (anthropics/claude-plugins-official).

1. **The schema docs should be browsable.** The reference favours a resource, meaning URI-identified data that the host application reads, for large reference data such as docs, schemas and configs. It also prefers one wherever "Claude decides to fetch" is the wrong mental model.

2. **Every table needs its own address.** A dynamic family of things is the case for a resource template. RFC 6570 URI templates allow one registration to answer for many URIs, so `db://{table}` covers all the tables, much as `file:///{path}` covers files.

3. **The application log keeps growing.** Content that changes independently of the conversation, such as log files or live data, also suits a resource. To keep it current, the server declares `subscribe: true` in its capabilities and emits `notifications/resources/updated`, and the host re-reads. Log tails, live dashboards and watched files are the uses the reference names.

4. **Users ask for the same error explanation again and again.** A one-click workflow is a prompt, a message template offered as a slash command or menu item. The reference recommends prompts for canned, repeated workflows such as `/explain-error`, `/summarize-thread` and `/draft-reply`, and rates them as near-zero code with high UX leverage.

5. **Claude must look something up on demand, with parameters.** The reference's decision table assigns this to a tool. If the user has to be asked something while that tool is running, the table points to elicitation.